**We already checksum our Agent Skills before deploying them for Claude. Why would we bother signing commits too?**

The two controls answer different questions. Checksums cover integrity: you compute them for reviewed Skills and verify them at deployment time, which shows whether the content is still what was reviewed. Signed commits cover provenance, meaning where the Skill content came from. Using signed commits in the Git repository that stores your Skill directories is the recommended way to ensure that provenance.

Both belong in an enterprise versioning strategy for Agent Skills, so keep the checksum step you have and add commit signing to the repository that holds `SKILL.md` and the bundled files for each Skill.